Does removing a security sign-off take a special administrator? A new hire at a street-parking finder asks, having noticed that some rows show a small bin symbol and others don't.

On the Security posture page in claude.ai, any member who can attest on the page can also clear an attestation. To do it, open the control's details, go to the actions menu at the end of the attestation's line, and choose **Clear attestation**. The page asks for confirmation.

Certain attestations have a trash-icon button where the menu would be. One example is an attestation that has ended on an automatic control or an information-only control.

Clearing deletes the comment irreversibly, even an unseen one, and ends an attestation still in effect. The page does not always allow attesting on that control again.